**Q: I assumed MCP Tasks was push-based and that polling was some fallback. Have I got that right?**

It's the other way around. In the MCP Tasks extension, which handles long-running operations by returning a task handle, polling is the default: the client repeatedly calls `tasks/get` with the `taskId` until the task reaches a terminal status (`completed`, `failed`, or `cancelled`).

Push updates are the optional path. If a server supports task notifications, sent as `notifications/tasks` and opted into through `subscriptions/listen`, a client can rely on them instead of polling. The condition matters, because relying on notifications works only when the server supports them. For a server that doesn't, your client tracks the task by polling.